# The Critical Path in a Claude API Agent

The critical path of an agent turn is the chain of steps that must finish before the user gets a response. Some work in a Claude API agent is slow but unavoidable, and the useful question for that work is whether it has to sit on this path. Tools and compaction are two cases.

**Tools.** A slow tool can often be sped up directly. Repeated lookups can be served from a cache of earlier results, a timeout caps how long one call can hold the loop, and a tool can be moved off the critical path where the task permits it. Async tools serve the last purpose for custom tools: the application answers the slow tool's call immediately, and Claude continues working while the tool runs.

**Compaction.** In a long session, compaction swaps older turns for a summary that the model writes on the server. Producing that summary is a generation like any other, so it takes time, and the main latency lever is which turn waits for it. There are two arrangements:

- With a token threshold as the trigger, the request that crosses the threshold writes the summary first. That turn is the one that waits.
- Where an on-demand form is offered, the application sends a separate request in the background while the context still has room. That request returns the summary, and no turn waits.

Either arrangement changes what the model sees, because a summary stands in for the original turns. Recall of earlier content should therefore be checked on an eval, meaning a set of test tasks scored for quality.